Blood samples in a planned trial will be tested at an outside laboratory and the results sent to a central team, and the project manager wants it settled who answers for what. The NIH/FDA Phase 2 and 3 protocol template in Anthropic's anthropics/healthcare repository asks for exactly this in Section 10.1.9.1. The protocol should describe data handling and record-keeping responsibilities for the Investigational New Drug (IND) or Investigational Device Exemption (IDE) sponsor, if applicable, and for the award site, clinical sites, laboratories and the Data Coordinating Center (DCC). The description covers each party's role in data collection, review of data, trial materials and reports, and retention of source documents, files and records. Coding dictionaries and reconciliation processes should be described where applicable. When data are generated in one location and transferred to another group, the protocol should state each party's responsibilities.